# What stays fixed while a conversation runs on Claude Opus 5.6

A Messages API conversation consists of the turns that your application sends with each request, along with a system prompt and tool definitions. Several Claude Opus 5.6 migration steps concern how stable those parts remain.

**The turns.** When a conversation changes models, keep sending its full history. This holds for every starting model, as does the instruction to leave room for long summaries if you use compaction. A stricter rule covers code that comes from Claude Opus 5.5, 5, 4.8, 4.7, 4.6, 4.5, 4.1, Claude Sonnet 5.5, or Claude Sonnet 5: leave earlier turns unchanged, and send every thinking block back. Claude Sonnet 5.6 is the one starting model whose migration doesn't list that rule.

**The system prompt and tools.** Some migration steps edit `system` (`system_` in Ruby, `System` in C# and Go) or `tools` (`Tools` in C# and Go). Apply such an edit in new conversations. If you apply it to a conversation that is already running, you might need to drop the failing blocks.

**Tools from MCP servers.** Applications that use the MCP connector, which links Claude to Model Context Protocol servers, should pin their MCP tool lists. Pinning is in beta. Any MCP server that the API rejects should be renamed. Both steps apply to the same nine starting models as the rule on earlier turns.

**The account.** Organizations that use several accounts keep each conversation in the account where it started, or in a linked account. This step covers a slightly shorter list of starting models: Claude Opus 5.5, 5, 4.8, 4.7, 4.6, 4.5, 4.1, and Claude Sonnet 5.